**Two exception types from a token refresh**

*What separates `RefreshOnHoldError` from `httpx2.HTTPStatusError` in the Linked billing sample? Writing my handlers now.*

They tell you whether the customer's refresh token may go out again. In Anthropic's Python sample for Claude Platform OAuth (beta), `refresh_connection()` raises `httpx2.HTTPStatusError` for a refusal that keeps the token usable. A `429` is one example: wait, then send it again.

`RefreshOnHoldError` is a class that the sample defines:

```python
class RefreshOnHoldError(Exception):
    """The refresh token must not be sent again. Don't catch this to try again.

    If new_tokens is set, only the write failed: store those tokens.
    """

    new_tokens: ConnectionTokens | None = None
```

Resending after this error can end the customer's link, so keep it out of any handler that tries again.